A request to check a shipment's status has no use for an agent's calendar, spreadsheet or code-review tools, yet loading all schemas upfront would place those definitions in context anyway. On the Claude API, the way to avoid this is to let Claude search the available tools and pull in just the schemas that matter for the request. The feature that does so is tool search.